**Q: We have our data warehouse hooked up. What will the financial-statements skill in Anthropic's finance plugin try to pull from it?**

The financial-statements skill in Anthropic's knowledge-work-plugins repository refers to connected systems by the placeholders `~~erp` and `~~data warehouse`. If either an ERP or a data warehouse is connected, the skill tells Claude to pull three things during the data-gathering step:

- trial balance or income statement data for the period you specified
- comparison period data, covering the prior period, the prior year and budget/forecast
- the account hierarchy and groupings used for presentation

For unfamiliar placeholders, or to check which tools are connected, the skill points to the `CONNECTORS.md` file.